**Tracing when retained prompts were pointed at an External Storage bucket**

The prompts and completions that Anthropic retains from a workspace are sent to an External Storage bucket after that storage is attached to the workspace and the attachment has taken effect. The Claude Compliance API logs the attachment under the type `platform_workspace_external_storage_attached`, which can be requested on its own:

```
GET /v1/compliance/activities?activity_types[]=platform_workspace_external_storage_attached
```

Every result gives the workspace in `workspace_id` and the storage's tagged ID in `external_storage_id`.